**Learning why a run ended in an error**

When the Claude Code CLI reports a terminal error result and exits, a program using the Claude Agent SDK for Python sees it in two places. The message stream ends with a `ResultMessage` holding that result, and an exception is raised with structured details on it. From the exception you can read `subtype`, `terminal_reason` and `api_error_status`, along with `result` and `errors`. Its class is `ResultError`, which derives from `ProcessError`.

```python
from claude_agent_sdk import query, ResultError

try:
    async for message in query(prompt="Hello"):
        print(message)
except ResultError as e:
    print(e.subtype, e.terminal_reason, e.api_error_status)
    print(e.result or e.errors)
```